While sharing her screen, a consultant accidentally shows the secret that authenticates her machine's link to Anthropic, and she wants it replaced.

The secret is the token of an Anthropic MCP tunnel, which authenticates the outbound connection that lets Claude call a private MCP server. In the Docker Compose setup from the mcp-tunnels plugin's `/create-docker-mcp-tunnel` command, it is stored as `TUNNEL_TOKEN` in `.env` and passed through to cloudflared, the tunnel agent.

She chooses **Rotate token** for the tunnel in the Claude Console. This invalidates the old token immediately, so the value in `.env` is no longer valid. She updates `TUNNEL_TOKEN` in `.env` with the new token and runs:

```bash
docker compose up -d cloudflared
```

The command has Claude mention rotation briefly as an operational note and not run it unprompted.